The lead engineer at a small agency is planning a Wix app with many parts: an admin screen, server-side endpoints, a component that visitors see on the site, custom business logic and stored records. Before adopting an AI coding aid, he wants to know whether it covers all of these or only one.

The Wix plugin for Claude provides 16 specialized skills, and its listing says they cover the full Wix CLI (command-line interface) development workflow. The areas it names line up with his plan:

- dashboard extensions
- backend APIs
- site widgets
- service plugins
- CMS (content management system) data collections

Since all 16 skills come in one plugin, his team can install it once and ask Claude for features in any of these areas as the app grows.